**Can Claude Code use Amazon Bedrock powered by Mantle? If so, what switches it on?**

It can. Support for Amazon Bedrock powered by Mantle was added in Claude Code 2.1.94, released April 7, 2026. You enable it with one environment variable, `CLAUDE_CODE_USE_MANTLE`, set to `1`:

```bash
export CLAUDE_CODE_USE_MANTLE=1
```

Because the support first appeared in 2.1.94, confirm that your installation is at least that version by running `claude --version` before you set the variable.